**If I delete a plugin marketplace from claude.ai, the plugins I already installed from it stay on my account, right?**

No. A marketplace is a source you install Claude plugins from, and removing one that you added also uninstalls every plugin you installed from it. Check what came from that marketplace before you remove it.

Undoing the removal takes two stages: add the marketplace again, then add each plugin you want from it.

Some marketplaces can't be removed at all. If the marketplace's menu says **Managed by your administrator**, you have no way to remove it yourself. Removal applies only to the other marketplaces.